**Q: How do I check whether my Claude Code sessions are hitting the cache, and how do I keep that number up?**

Run this command in Claude Code:

```
/usage
```

It shows how much of your usage is cached reads, meaning context reread from cache. Anthropic recommends three habits to protect that number:

- Pick your model at the start of a session rather than switching midway.
- Compact before you step away rather than after.
- If you're on an API key or cloud provider, set the one-hour cache lifetime for long sessions.

Anthropic suggested pointing Claude Opus 5.5 at open-ended, context-heavy work, where these habits compound.